A platform engineer relies on forty or so automated procedures and wants none of them removed. Claude has stopped matching some to his requests, and the debug log warns that their combined listing is over its limit.

In Claude Code, the skill listing is the set of skill names and descriptions loaded into context. Its character budget scales at 1% of the model's context window, and descriptions get dropped when it overflows. He can raise the budget in either of two ways:

- Set the `skillListingBudgetFraction` setting, for example to `0.02` for 2%.
- Set the `SLASH_COMMAND_TOOL_CHAR_BUDGET` environment variable to a fixed character count.

He chooses `0.02`. A larger budget doesn't change the separate per-entry cap of 1,536 characters on each skill's combined `description` and `when_to_use` text, which `skillListingMaxDescChars` controls.